**New to this: can my Claude Code launcher print a little "entering sandbox" banner so people know it ran?**

Leave the banner out. A launcher set through `CLAUDE_CODE_PROCESS_WRAPPER` (v2.1.208 or later, ignored on Windows) must not write to the terminal or standard output before Claude Code starts, for two reasons.

First, if the session dies before it initializes, whatever was printed before the script's `exec` is reported as the crash cause. Second, text on standard output also reaches any program reading Claude Code's output, such as a script that parses `claude -p` results.

To see whether the launcher is applied, run `/status` in a session and read the Self-exec entry, which shows the resolved launch command.